**For our vendor file, I was going to record Anthropic as a technology provider for the Claude for Financial Advisors plugin, not as an adviser or fiduciary. Does that match how Anthropic describes itself?**

It matches. In the plugin's disclosure, Anthropic states that it is "a technology provider only." It adds that it is not acting as, or holding itself out as, an investment adviser, broker-dealer, bank, lender, fiduciary, insurance intermediary or payment services provider. The list closes with a catch-all for any other regulated financial services provider. The same disclosure describes the plugin as an AI-powered technology service that assists financial professionals with their work.